**Does disabling nonessential traffic hide spend amounts?**

*We set `CLAUDE_CODE_DISABLE_NONESSENTIAL_TRAFFIC` on every laptop. As I remember it, that means our developers never see dollar figures for their Claude apps gateway cap.*

That was true of older versions. Claude Code reads the spend-limit dollar amounts with a separate request to the gateway. Before v2.1.295, it skipped that request when the variable was set, so `/usage` and the status line showed the percentage and the reset date with no dollar amounts.

From v2.1.295, Claude Code sends the request even with `CLAUDE_CODE_DISABLE_NONESSENTIAL_TRAFFIC` set on developers' machines. The gateway server also needs v2.1.284 or later for the **Spend limit** bar to show spend and cap in US dollars.